**What would a Claude Sonnet 5.5 coding agent cost without prompt caching? I've seen both 2.8x and 3.1x quoted.**

Both figures describe `high` effort, at different cache-read prices. Anthropic took the token counts from its Claude Sonnet 5.5 SWE-bench Pro runs over 478 problems and re-priced every input token at the input price, leaving output unchanged. With cache reads (prompt content served from the cache) at $0.10 USD per million tokens, the uncached cost is 3.1 times the cached cost at `high`, the model's default effort, and 2.4 times at `medium`. At the launch cache-read price of $0.20 USD per million tokens, the factor at `high` is 2.8. The cheaper read price lowers the cached bill, which is why the multiple rose. These prices apply to Claude Sonnet 5.5 specifically.